Family histories produced by a genealogy app occasionally break off in the middle of an ancestor's name. The app streams Claude's tool input into a save-chapter tool with `eager_input_streaming` set to `true`, and only the longest chapters fail.

The likely cause shows up in the stop reason, the value the Claude Messages API gives for why a response ended. When it is `max_tokens`, the response may have stopped midway through a tool parameter, leaving the accumulated `partial_json` text incomplete.

The app should check the stop reason on each streamed response before treating a chapter as finished. On `max_tokens` it has two options: send the request again with a higher `max_tokens`, or repair the partial input it already holds. The parse of the accumulated string stays guarded either way, because fine-grained tool streaming can deliver invalid JSON for lack of server-side validation.